Past incidents supplied the test cases, and engineers familiar with the code confirmed every bug. Louis Claxton, Reshmi Krishna and Bernard Park report this method in their December 17, 2026 article "The path to an AI-native SDLC": Anthropic gathered earlier pull requests that had caused incidents, along with the reverts and fix-forwards that went with them. The result was its reviewer's eval set, a group of test cases defining correct results.